A help desk technician at a small architecture firm gets a screenshot from a colleague who uses claude.ai. It shows stored browser entries that mention a device and consent, and the colleague asks whether they come from advertisers.

They do not. Anthropic lists four first-party cookies, which come from Anthropic itself, with security as their purpose:

- `__ssid`: 13 months, on anthropic.com and claude.ai
- `anthropic-device-id`: 10 months, on claude.ai and console.anthropic.com
- `anthropic-consent-preferences`: 1 year, on anthropic.com and claude.ai
- `cai_touch`: 1 year, on claude.ai

The technician can match the names in the screenshot against this list and reply that all four are necessary cookies. That category provides the basic functionality of Anthropic's Services, including security, and cannot be refused. The longest-lived of the four is `__ssid`, and the shortest-lived is `anthropic-device-id`.